Should the original system prompt be rewritten when a later Claude API request brings a new instruction? In the Anthropic C# SDK it stays as it was. If the first request sent "You are a code reviewer.", the follow-up sends those same words, and the added instruction goes into `Messages` as a `SystemMessageParam` behind a user message. The property that keeps its value across requests is `System` on `MessageCreateParams`.

```csharp
messages.Add(new UserMessageParam { Content = "Now review the calling code." });
messages.Add(new SystemMessageParam { Content = "From now on, include type annotations." });

var second = await client.Messages.Create(new MessageCreateParams
{
    Model = "claude-opus-5-6",
    MaxTokens = 1024,
    System = "You are a code reviewer.",   // same as the first request
    Messages = messages,
});
```